# Migrating existing Python tools to strict mode

Suppose an agent built with the Anthropic Python SDK already calls `search_flights` and `search_hotels`, and sometimes receives `"2"` where it needs `2`. Strict tool use on the Claude API makes tool inputs follow their JSON Schema. The migration takes four steps.

**Step 1: mark each tool.** `strict` is a top-level property of the individual tool definition, so both tools need it:

```python
response = client.messages.create(
    model="claude-opus-5-6",
    max_tokens=1024,
    messages=[...],
    tools=[
        {"name": "search_flights", "strict": True, "input_schema": {...}},
        {"name": "search_hotels", "strict": True, "input_schema": {...}},
    ],
)
```

The `computer_toolset_20260801` and `browser_toolset_20260801` entries don't accept `strict: true`, and a request that sets it on either one is rejected.

**Step 2: fill in each schema.** Give every tool a `"type": "object"` schema with `properties`, `required` and `"additionalProperties": False`. Optional fields can stay optional, as `passengers` does here:

```python
"input_schema": {
    "type": "object",
    "properties": {
        "destination": {"type": "string"},
        "departure_date": {"type": "string", "format": "date"},
        "passengers": {"type": "integer", "enum": [1, 2, 3, 4, 5, 6, 7, 8, 9, 10]},
    },
    "required": ["destination", "departure_date"],
    "additionalProperties": False,
}
```

**Step 3: allow for missing calls.** A call can still miss its schema or refer to a client tool the request never supplied. With models later than Claude 5.5, the result can be a response holding fewer calls than anticipated, without an error, or rarely one that stops with `schema_enforcement_failed`. Discard the latter and leave its calls unexecuted.

**Step 4: gate execution when streaming.** Wait for the stream to end with `message_stop`, confirm that the stop reason is `tool_use`, and only then run the calls. Any other stop, or an `error` event, means the last call might be incomplete, and even blocks that closed are unsafe to run.